**Q: We write mostly Elixir. I figure cubic's reviews are really only good for TypeScript and Python shops, right?**

Anthropic's case study on cubic says otherwise, and it names Elixir specifically. cubic is an AI-powered code review platform that chose Claude Sonnet 4, and multi-language support is one of the capabilities the case study listed for it. According to the study, Claude delivers consistent code review quality in cubic across programming languages, from TypeScript and Python to less common ones like Elixir. The claim concerns consistency of review quality, with Elixir given as the example of a less common language.